Watching an agent run before writing any code is the first step Anthropic offers to teams considering a commerce agent, through a self-guided demo. The next step is adapting the agent to the company's own catalogs, policies and brand with Claude Code. Three build paths are available: the Messages API, the Agent SDK and Claude Managed Agents, which is in beta. The complete, working shopping agent and merchant agent behind this process are held in the repository of Anthropic's commerce agent blueprint.